**I already have my own tool called `wait`, which I wrote long ago. Why does the API still say that I need an entry for the wait tool?**

A custom tool named `wait` doesn't count as the wait tool for async tools in the Claude Messages API. Matching the name isn't enough, so a request with a running or late result still lacks the entry that it needs.

Rename your custom tool first, for example to `pause_job`, and rename its earlier calls in `messages` to match. Then add the wait tool to `tools`. The order matters because the wait tool's name is always `wait`. If both tools sit in `tools` under that name, the request fails with a different 400 error, `Tool names must be unique`.